**How the objects of workload identity federation depend on each other**

Workload identity federation (WIF) in the Admin API is assembled from three objects and one membership. For GitHub Actions this means four Python calls under `client.beta.organization`, all made with an `org:admin` OAuth token; API keys are rejected.

Two of the objects depend on nothing else and come first. The *service account* is the identity, and the *issuer* describes GitHub's token service:

```python
sa = client.beta.organization.service_accounts.create(
    name="inference-worker", organization_role="developer"
)
issuer = client.beta.organization.federation.issuers.create(
    name="github-actions",
    issuer_url="https://token.actions.githubusercontent.com",
    jwks={"type": "discovery"},
)
```

The *rule*, made with `federation.rules.create`, joins them, which is why it comes third. It refers to the issuer through `issuer_id=issuer.id` and to the identity through `target={"type": "service_account", "service_account_id": sa.id}`. It also fixes the access that results: `workspace_id="wrkspc_..."` picks the workspace, `oauth_scope="workspace:developer"` picks the scope, and `token_lifetime_seconds=600` sets the token's lifetime.

Naming a workspace in the rule does not put the service account there. Token exchange requires that membership, and the fourth call supplies it:

```python
client.beta.organization.service_accounts.workspaces.add(
    sa.id, workspace_id="wrkspc_...", workspace_role="workspace_developer"
)
```

When the rule points at the Default Workspace, omit this call, because the service account is already in it.

Notice the direction of that last method. It hangs off `service_accounts` and takes the service account's ID first. People are added the other way round, with the workspace's ID first: `workspaces.members.add(ws.id, user_id="user_...", workspace_role="workspace_developer")`.